When the network has a forward proxy, configure it first and deploy the tunnel afterward. Two cases are exempt: the proxy setup was already completed for this install, or you're following the add-a-host procedure, which copies the first host's files. The firewall must also permit DNS and outbound TCP 443 to the required hostnames. Where an IP allowlist exists, it needs the egress address of the deployment or its forward proxy, entered by an Owner. These are the network requirements for an MCP tunnel in Claude Enterprise.